A student teacher is planning four units this spring: addition stories, unit rates, fractions and multi-digit multiplication. She keeps drawing the same picture for all of them and suspects each topic needs its own.

The math reference of Anthropic's `k12-lesson-differentiation` skill accepts visual organizers as below-level scaffolds when they match the mathematical concept, and it gives Claude a table pairing each concept type with a primary visual model. Part-whole or additive reasoning goes with a tape diagram or part-whole diagram. Multiplicative, ratio or rate reasoning goes with a double number line or ratio table. Fractions as quantities on a number line go with a number line. Area or multiplication structure goes with an area model or array.

For her unit-rate lesson, then, the matching organizer on the Below-tier worksheet is a double number line or a ratio table.